**What to do with an MCP SEP opened before the new release cycle**

An author with an open upstream SEP pull request for the Model Context Protocol (MCP) has two tasks ahead of the next formal review: secure a sponsor, either a Working Group or the Core Maintainer group, and get into the review queue. Reopening the pull request in a Working Group repository is unnecessary, and its number, discussions, and finished decisions carry over. If the proposal was already accepted, that status stands, but release-readiness requirements still apply. These provisions are the transition rules in SEP-3398, accepted 2026-10-14.